**Design note: why a Claude model × effort walk starts at the top left**

The staircase walk searches a grid whose rows are Claude model tiers ordered by capability and whose columns run from low to high effort. Each probe passes or fails a pre-registered quality floor, and the cheapest passing cell so far is the incumbent. The walk begins at the highest cost-plausible new-generation tier at low effort.

*Unambiguous moves.* From the top-left corner, a pass prunes in one direction and a fail prunes in the other. The bottom-left corner lacks this property, because a failure there leaves two uphill options, a higher tier or a higher effort, and nothing distinguishes them short of probing both.

*A bounded first spend.* The entry cell is the cheapest cell the top tier has, which limits the cost of the first probe.

*A regime test.* Should every cell in the top row miss the floor, the eval lies at or beyond the capability frontier of the models. An upgrade is then about quality, and the right action is to end the hunt for savings and report that finding.

The design has one acknowledged cost. Until something passes there is no incumbent to prune against, so moving right along the top row has no cost ceiling. That exposure is what the regime test costs.

Workload profiling does not override this choice. The round-0 diagnostic, run before the grid on output-token share, turns per task and effort sensitivity, tells you where to spend repeats and has no say over the entry cell.